To confirm a Claude Code plugin skill is put together correctly, verify that each referenced file really exists, that the Markdown body is there and has substance, and that SKILL.md carries valid YAML frontmatter with `name` and `description` fields. Those requirements make up the "Structure" group in the validation checklist of skill-development, a skill in Anthropic's plugin-dev toolkit.